# How to add Skills support to an MCP server

The Skills extension for the Model Context Protocol (MCP) lets a server offer skills, which are directories containing a `SKILL.md` file and optional supporting files. These steps cover the server's obligations for declaring and listing them.

**1. Declare support.** In `server/discover`, the server MUST declare two things together: the `resources` capability and the `io.modelcontextprotocol/skills` extension.

```json
{
  "capabilities": {
    "resources": {},
    "extensions": {
      "io.modelcontextprotocol/skills": {
        "directoryRead": true
      }
    }
  }
}
```

**2. Implement both skill methods.** Declaring the extension commits the server to `skills/list` and `skills/get`; each one is a MUST. Clients send these requests only once they have observed the declaration. The files themselves are served through `resources/read`.

**3. Choose URIs.** Servers SHOULD use the `skill://` scheme, as in `skill://code-review/SKILL.md`, and MAY use a different one. Either way, the scheme is not what marks a resource as a skill, because hosts MUST NOT identify a skill solely by its URI scheme.

**4. Build a manifest for each skill.** A manifest is the list of files in a skill entry's `resources` field. It MUST cover `SKILL.md` and every supporting file. Each item carries the file's URI in `uri`, its SHA-256 digest in `digest`, and its length in bytes in `size`:

```json
{
  "uri": "skill://code-review/references/checklist.md",
  "digest": "sha256:dbab2de7bf7db9cc95cb6ce681c3690b26184db39f75b958a0287ca6d9e24e20",
  "size": 65
}
```

The digest is written with the `sha256:` prefix followed by the hexadecimal value.